Output tokens from Claude Fable 5.2 and Claude Mythos 5.2 are billed at one of three rates, identical for both models. The standard rate is $40 USD per million tokens. Batch processing brings it down to $20, and fast mode raises it to $80. Claude Fable 5.1 and Claude Mythos 5.1 have a higher standard output price of $50 USD per million tokens.